Months ago, someone at Samir's company saved a short timeout among the environment variables in the admin console, and nobody has thought about it since. Samir is about to approve a Claude Desktop update for 200 developers.

He should look at those saved values first. With v20.24353.0 (2027-01-05), a third-party (3P) change made Code sessions follow the variables under `env` in the Enterprise Admin Console's Claude Code settings that turn features off or set timeouts and size limits. Variables already saved there started to apply with this update, so the forgotten timeout would take effect.

Samir reviews the `env` list and corrects what is out of date. He can also use it on purpose for such limits, with one caveat: over SSH and in WSL, few of the variables apply.